**Q: Where does the Clinical Trial Forecast skill keep its instructions for pulling claims out of a report?**

They are in `reference/inline_prompts.md`, inside the `clinical-trial-forecast` folder of Anthropic's `anthropics/life-sciences` GitHub repository. Clinical Trial Forecast is a skill that estimates the probability that a registered clinical trial meets its goal, and its claim-extraction step follows the prompt kept in that file. The step reads the forecast report from a file. Each extracted claim also gets a public restatement, because the skill's claim checkers may use outside sources.